**A trade-off on two platforms: your own sandbox or memory**

Developers on Claude Models on Google Cloud (Anthropic managed) or Claude Platform on AWS can't have a Claude Managed Agents (beta) session that both runs tools on their own infrastructure and keeps one particular feature. Sessions there get the feature only in a cloud environment, where Anthropic runs the sandbox, and it doesn't carry over to a `self_hosted` environment. The feature in question is memory stores.